Guardrail, context length and decoding failures are Foundation Models errors, and a request can also fail in transport. In a Swift app that passes a `ClaudeLanguageModel` to Apple's `LanguageModelSession`, these errors are handled in the final, general `catch`, placed after any matched `ClaudeError` cases. The types prefixed with Claude come from the Claude for Foundation Models package, a beta that targets the OS 27 betas.

```swift
do {
  let response = try await session.respond(to: "Plan a trip to Tokyo.")
  print(response.content)
} catch ClaudeError.missingCredential {
  // Claude provider error: prompt for an API key.
} catch {
  // Foundation Models errors (guardrails, context length, decoding) and transport errors.
}
```